**Where the real cause of a throttled run is recorded**

Look at the failed threads' events, not the run's ending, to explain a workflow run that collapsed under rate limits or overload in Claude Managed Agents (beta). A `session.error` of type `model_rate_limited_error` or `model_overloaded_error` appears on the thread's own stream, and `retry_status.type` reads `exhausted` when the thread failed. Whether that failure ends the run depends on the workflow, the program the agent wrote. When it does, the run reports only `program_error`.